**How to set up Claude Cowork to summarize a quarter of call transcripts**

These steps prepare Claude Cowork to read customer call transcripts and write a themes brief, a one-page summary of recurring customer themes.

1. **Connect your tools.** Open Customize → Connectors in Cowork. Connectors such as Salesforce and Google Drive let Cowork work directly with your systems, and you control the permissions and access. With Salesforce connected, Cowork can read call notes logged to an opportunity, which ties each theme back to accounts.

2. **Build one folder.** Drag the files you will use into a single folder on your machine: the transcript exports, a previous themes brief if you have one, and your theme taxonomy if you keep one. A folder named `Calls / 2026-Q1` might hold `northwind-2026-01-14.txt`, `acme-2026-02-03.txt`, `globex-2026-03-11.txt` and `themes-taxonomy.docx`.

3. **Point Cowork at the folder.** Cowork reads every transcript in place, in one pass.

4. **Create a project if the job recurs.** When you run this analysis each quarter, make a Cowork project from the folder. Your taxonomy, instructions and memory then stay attached to it.

5. **Send the prompt.**

```
Read every transcript in this folder and cluster what customers are saying into themes. For each theme give me the count, the best one-line quote, and which accounts said it. Write the one-page themes brief to the folder for product and marketing.
```

6. **Open the brief.** Look for it in the same folder. Cowork writes it next to the transcripts so that a theme can be traced to the calls behind it.